**Our Claude for Excel and Word traffic goes through Vertex AI. Finance wants a spend report. Do I get it from Claude's admin console?**

Not with that setup. The usage analytics and spend tracking for Claude for M365, meaning the Claude Enterprise Analytics API and the CSV exports for Team and Enterprise plans in the admin console, apply when users sign in directly with their Claude accounts. When the add-ins connect through a third-party platform, whether Amazon Bedrock, Google Cloud Vertex AI, Microsoft Foundry, or an LLM gateway, usage and spend are tracked elsewhere: in your cloud provider's billing console and your gateway's logging. For your report, start with your Google Cloud billing console.